**From sticky-note prompts to saved test cases**

Elena, a product manager, has a Claude Code skill, a `SKILL.md` instruction file named `summarize-changes`. She keeps her trial prompts in a notes app and retypes them after every edit, and she half remembers what a good answer should contain.

The skill-creator plugin for Claude Code replaces that routine. With the plugin installed, she starts an evaluation by asking Claude in plain language:

```text
evaluate my summarize-changes skill with skill-creator
```

The plugin walks her through writing test cases and then runs the comparison loop. It stores the prompts, the input files and the expected behavior in `evals/evals.json`, inside the skill's directory.

This file uses skill-creator's own format. It isn't interchangeable with the format of `claude plugin eval`, the separate tool for skills that ship in a plugin.